**Design check: I poll chats by `updated_at` and mirror their tags into a warehouse. Any holes?**

One significant hole: a tag change might not change a chat's `updated_at`, so your Claude Enterprise Compliance API poll can miss it. Follow the `claude_chat_tags_updated` activity in the Activity Feed to catch tag edits.

That activity carries limited detail. It lists the IDs of the tag keys that changed, prefixed `tkey_`, and never a key's text or a value. To read a key's text, get the tag key by its ID using an Enterprise Admin API key that has the `read:project_tags` scope. Current values come from the `tags` object that List chats and Get chat messages return. Moving a chat into or out of a project doesn't record the activity.